The 14-day refund for the European Economic Area (EEA) and the United Kingdom (UK) applies to customers of paid Claude plans in those regions. They may receive a refund within 14 days of purchase, and they may find the option available in their Settings. The amount is prorated according to use, which means that the customer's use of the plan determines how much is returned.